Reviewing a plan for a garden-center chain, an engineer wants to confirm that the bucket is fully configured before any outside role exists. The Amazon S3 Terraform file for Enterprise Frontier Safeguards (EFS) on Claude Platform fixes that order with a `depends_on` chain:

1. Ownership controls, `BucketOwnerEnforced`.
2. Public access block, all four settings `true`.
3. Versioning, `Enabled`.
4. Default encryption, `aws:kms` with the key that the file creates and `bucket_key_enabled = true`.
5. Lifecycle rules.
6. Four S3 Inventory configurations.
7. The bucket policy.
8. The five roles that Anthropic uses for retained data.

Everything in steps 1 to 7 is marked `prevent_destroy = true`, so Terraform refuses a plan that deletes or replaces it. That protection lasts only while the resource's block stays in the file; after a block is deleted, the next apply destroys what it described. Running `terraform state rm` first keeps a resource while ending Terraform's management of it.